For wrapped MCP (Model Context Protocol) tools to keep working, a Claude Managed Agents (beta) self-hosted worker holds one MCP session from startup onward. Python code gets this through nesting, and `/workspace` must exist beforehand:

```python
async with (
    streamable_http_client(MCP_SERVER_URL) as (read, write, _),
    ClientSession(read, write) as mcp_session,
    AsyncAnthropic(auth_token=environment_key) as client,
):
    await mcp_session.initialize()
    listed = await mcp_session.list_tools()
    mcp_tools = [async_mcp_tool(tool, mcp_session) for tool in listed.tools]
    await EnvironmentWorker(
        client,
        environment_id=environment_id,
        environment_key=environment_key,
        workdir="/workspace",
        tools=lambda env: [*beta_agent_toolset_20260401(env), *mcp_tools],
    ).run()
```

The class awaited inside the block is `EnvironmentWorker`, imported from `anthropic.lib.environments`.